**`client.files.download` and `write_to_file`**

`client.files.download(file_id=file_id)` is the Files API call in the Anthropic Python SDK that fetches the content of a file, such as a document generated by an Agent Skill during code execution. The object it returns has a `write_to_file` method that saves the content to disk. Pairing it with `client.files.retrieve_metadata` supplies the filename to save under. Here `file_id` is the identifier taken from the Messages API response:

```python
file_metadata = client.files.retrieve_metadata(file_id=file_id)
file_content = client.files.download(file_id=file_id)
file_content.write_to_file(file_metadata.filename)
```